**Getting the session identifier inside a Bash tool command**

Hooks in Claude Code receive a `session_id`. A script launched by the Bash tool may need that identifier as well, for example to label its output so that it lines up with what a hook recorded. Version 2.1.132 (May 6, 2026) placed a matching value in the Bash tool's subprocess environment under the name `CLAUDE_CODE_SESSION_ID`:

```bash
printenv CLAUDE_CODE_SESSION_ID
```